Grace runs the Claude apps gateway on Amazon Bedrock for her company. Developers often cancel requests midway, and she had noticed the gateway sending tiny one-token requests afterward in order to count the input tokens of the aborted ones.

Claude Code 2.1.260, released September 3, 2026, improved this. On Amazon Bedrock, the gateway now counts input tokens for an aborted request with AWS's CountTokens API, which is free, in place of the one-token request.

The improvement comes with one task for Grace. She needs to grant this AWS permission so that the gateway can call the API:

```
bedrock:CountTokens
```

The change was reported for the Claude apps gateway on Amazon Bedrock, and it concerns the input tokens of aborted requests. Adding the permission belongs on her upgrade checklist for 2.1.260.